When an AI draft of classroom material needs work, the follow-up request should name the specific change, and "make it better" names none. If the directions for a center activity need to be briefer and more visual, a teacher could write "shorten the steps in the center directions and add a picture cue for each one," submit it, and set the new version against the first. Claude Academy's "AI Fluency for K-12 Educators" course calls this kind of request a concrete revision prompt.